**A failed Claude Code update wiped out `claude.exe` on my Windows machine. Must I reinstall from scratch?**

Not necessarily. A failed update can leave a backup in `%USERPROFILE%\.local\bin`, named `claude.exe.old.` plus a numeric timestamp. This PowerShell command picks the newest backup and renames it to `claude.exe`:

```powershell
Get-ChildItem "$env:USERPROFILE\.local\bin\claude.exe.old.*" | Sort-Object Name | Select-Object -Last 1 | Rename-Item -NewName claude.exe
```

Check the result with `claude --version`. A restored executable prints a version number.

Reinstalling Claude Code becomes the answer in two situations: no `claude.exe.old.*` file exists, or `claude` keeps failing after the rename. In either one, run:

```powershell
irm https://claude.ai/install.ps1 | iex
```